Streaming events from an agent, or sending it a message, requires a session ID in Claude Managed Agents (beta). That ID is `session.id`, and it comes from pairing an existing agent with an existing environment. In Python the two parameter names differ in form: the environment's ID is passed as `environment_id`, while the agent's ID is passed as plain `agent`. The method that takes them is `client.beta.sessions.create`.

```python
session = client.beta.sessions.create(
    agent=agent.id, environment_id=environment.id, title="Quickstart session"
)

with client.beta.sessions.events.stream(session.id) as stream:
    ...
```